Wrapping a path in quotation marks will stop Claude Code from importing it into a CLAUDE.md, even when the spaces inside are also escaped. For a folder whose name contains a space, such as `Design Docs`, leave the quotes off and precede every space with a backslash: `@Design\ Docs/api-conventions.md`. Backslash-escaped spaces are how the CLAUDE.md `@path` import, which loads another file into context, accepts such paths.